A travel-planning agent compares fares over dozens of searches and keeps notes in files while older search results get dropped. The team is moving it to Claude Opus 5.6 and asks what to recheck first.

The agent uses the memory tool together with tool result clearing (`clear_tool_uses_20250919`), part of the context editing beta (`context-management-2025-06-27`) on the Claude API. With this pairing, the API normally warns Claude as the clearing threshold gets close, so it can save what matters. Claude Opus 5.6 and Claude Sonnet 5.6 do not receive that warning from the API. The memory tool's own instruction to save progress remains, but the team should run long sessions past the trigger and check that fares and constraints reached memory before being cleared. If something needed from one tool's results goes missing, that tool can be listed in `exclude_tools`.